During a lunchtime demo of a crossword-clue agent, a curious teammate at the puzzle studio asks the presenter a side question: is the platform feature behind it HIPAA eligible, or at least some parts of it? The presenter wants to give an accurate answer even though crosswords have nothing to do with it.

The agent runs on Claude Managed Agents, a beta feature, and the answer is no on both counts. Managed Agents is not eligible for HIPAA, and this status applies to all Managed Agents sub-features, so no individual part is an exception. The endpoints covered are `/v1/agents`, `/v1/sessions` and `/v1/environments`. The presenter can tell the teammate that the same answer holds for defining agents, running sessions and setting up environments.